**Q: I'm porting code from Amazon Bedrock, where I add `user_profile_id` to the JSON body. Same thing on Claude Models on Google Cloud (Google managed), right?**

No, the placement differs. The body field is what Amazon Bedrock uses. Claude Models on Google Cloud (Google managed) takes the user profile ID, which attributes the request to an end customer, in a header and not in the request body:

```
anthropic-user-profile-id: uprof_011CZkZCu8hGbp5mYRQgUmz9
```

If you use an Anthropic SDK, install the latest version of the client for this platform (`AnthropicVertex`, with other names in languages such as C# and Go) and pass the ID in its user profile argument. The client then sends the header for you.